The reg-gap-analysis skill in Anthropic's privacy-legal plugin (claude-for-legal repository) scripts what Claude says when the configured legal research tool has thin coverage. Claude states how many results the tool returned, notes that coverage appears thin for the regime or topic, and offers four options: (1) broaden the search query, (2) try a different research tool, (3) search the web, or (4) flag as unverified and stop. Web results under the third option are tagged `[web search — verify]` and should be checked against the issuing authority before anyone relies on them.